**Finding out why the agent stopped**

The pager wakes Anjali, an on-call engineer, because a Managed Agents session at her logistics company has gone quiet. She needs to tell an agent that is waiting from one that broke.

Two attributes on the OpenTelemetry `anthropic.session.turn` span answer this. The Claude API emits that span for each turn, the work an agent does on a session thread for one trigger.

`anthropic.session.turn.stop_reason` says why the turn ended. Its value is the `stop_reason.type` of the `session.thread_status_idle` event, for example `requires_action`. The attribute is absent when the thread didn't go idle, so Anjali's alert rules can't assume that every turn has it.

`error.type` is the one to read if the turn failed. It holds the `error.type` of the `session.error` event that ended the turn.